# Incident Walkthrough: The Ticket That Was Filed Twice

Consider a C# service that drives a Claude Managed Agents session (beta) and offers the agent a custom tool, meaning a tool that the client itself runs, which files a support ticket. One request produces two tickets.

**Sequence**

1. The agent calls the tool. The service's `await foreach` loop over `stream.Enumerate()` runs it inline and reads no events while the slow ticket system responds.
2. The ticket is created, but sending the `BetaManagedAgentsUserCustomToolResultEventParams` result fails.
3. The stream stalls and throws `TaskCanceledException`.
4. The service reconnects, finds the call in the event history without a result, and runs it again.

**What was handled correctly**

Step 3 is a known outcome, because a session stream can end or throw before the turn is over. The service reconnected without sending the user's message a second time, which is the required behavior.

**What went wrong**

A call whose result never reached the server looks just like a call that nobody has started. The service trusted the history alone and broke the rule that no call is started twice.

**Fixes**

- The function that runs custom tools writes the call's ID to storage before the tool starts, and writes the output before the result is sent. That storage has to outlive the client process. This work comes before any reconnect logic is added.
- On finding a stored call, the service resends the stored output. When no output is available, it sends an error result (`IsError = true`) saying that the outcome is unknown.
- The basic loop answers one call at a time, so the ticket tool and any approval prompts move into their own tasks and the loop keeps reading the stream.